**Sending zero to mean "no cap"**

A developer building a transcript viewer for a support team wants tool inputs and outputs cut as little as possible. Following a habit from other tools, she sets the size caps to `0`, and Claude Platform's Compliance API returns HTTP 400 `invalid_request_error`.

Two endpoints serve session transcripts, one for local sessions on users' machines and one for remote sessions in the cloud:

```text
GET /v1/compliance/apps/sessions/local/{session_id}/messages
GET /v1/compliance/apps/sessions/remote/{session_id}/messages
```

Both take the truncation parameters `tool_use_input_max_bytes` and `tool_result_max_bytes`. Each parameter accepts a positive byte count or `-1`, which selects the server maximum. Zero is neither, so it fails validation.

For the largest size the server allows, she sends `-1`:

```text
GET /v1/compliance/apps/sessions/local/{session_id}/messages?tool_use_input_max_bytes=-1&tool_result_max_bytes=-1
```